**`~/.tmux.conf` settings for Claude Code**

`~/.tmux.conf` is where you fix two defaults that affect Claude Code inside tmux: Shift+Enter submits instead of inserting a newline, and desktop notifications don't reach the outer terminal. Add these four lines:

```bash
set -g allow-passthrough on
set -g focus-events on
set -s extended-keys on
set -as terminal-features 'xterm*:extkeys'
```

Run `tmux source-file ~/.tmux.conf` to apply them to the running server. Restart Claude Code afterward; for Shift+Enter, detach from tmux and attach again first. tmux older than 3.3 has no `allow-passthrough`.